# How to ship the agent image and configure the runtime for the Long-Horizon Coding Agent demo

Anthropic's Long-Horizon Coding Agent demo (GitHub repository anthropics/riv2025-long-horizon-coding-agent-demo) builds full-stack applications from GitHub issues using AWS Bedrock AgentCore and the Claude Agent SDK. It was built for AWS re:Invent 2025, and the repository is archived and unmaintained. The steps below follow the checklist for new forks in its LEARNINGS.md, after the infrastructure has been deployed. `<REGION>` stands for your target AWS region, and `<ECR_URI>` for the ECR repository URI that `make show-config` prints.

**1. Log in, build and push.** The image goes out in three commands, with the login arguments abbreviated as the checklist abbreviates them:

```bash
aws ecr get-login-password --region <REGION> | docker login ...
docker build --platform linux/arm64 -t <ECR_URI>:latest .
docker push <ECR_URI>:latest
```

Keep the `--platform linux/arm64` flag on the build command, since the checklist targets that platform for the agent's image.

**2. Configure the runtime.** Update the AgentCore runtime and then check its state:

```bash
make update-runtime-env AWS_REGION=<REGION>
make get-runtime
```

The region should always be passed explicitly on the first command. Wait until the second reports `"status": "READY"`.

**3. Record the deployment's identifiers in GitHub.** The runtime's ID goes into the repository variable `AGENTCORE_AGENT_ID`. Alongside it, set `AWS_REGION` to the target region (all 5 workflows use it), `AWS_ACCOUNT_ID` to your 12-digit AWS account number, and `APP_CDK_STACK_NAME` to the CDK stack name for the generated app.